**A branching script for a print shop's supplies**

Paper stock, toner and binding coils run low at unpredictable times, so a print shop's developer wired Claude to a stock lookup and a reorder function. Between the two calls sits his own pile of if-statements: if the count is low, check open jobs; if a big job is due, order extra. Each new product adds another branch.

Thinking on Claude Platform gives the agent room for that middle step. A Claude agent that uses tools can reason between its tool calls, so the point after the stock lookup and before the reorder is a place where reasoning can happen. Anthropic's example "Build an agent that thinks across tool calls" is a close match for the shop. It builds a small inventory agent that reasons between tool calls and also keeps its reasoning from one turn to the next.